While building a sales dashboard, a developer logs every request Claude makes for her database tool. She wants each entry to show whether a script issued the request, and which script run it was.

The Claude API reports this for programmatic tool calling, where code that Claude wrote calls your tools from a code execution container (version `code_execution_20260120` or later). A call made by running code arrives as a `tool_use` block with `id`, `name`, `input` and a `caller` object:

```json
{
  "type": "tool_use",
  "id": "toolu_abc123",
  "name": "query_database",
  "input": { "sql": "<sql>" },
  "caller": {
    "type": "code_execution_20260120",
    "tool_id": "srvtoolu_xyz789"
  }
}
```

The `caller.type` value names the code execution version, and `caller.tool_id` points to the code execution that made the call. She can group her log entries by that `srvtoolu_` ID.